**My prompt tells the agent to edit the mounted config.json in place. What's the right pattern if that isn't allowed?**

Have the agent write the changed version to a new path within the sandbox. In Claude Managed Agents (beta), mounted files are read-only copies, so in-place edits to the mounted file aren't possible.

If you mounted the file with `mount_path` set to `/config.json`, the agent reads it at `/mnt/session/uploads/config.json`. Rephrase the instruction along these lines: "Read `/mnt/session/uploads/config.json`, apply the changes, and save the result to `/mnt/session/outputs/config.json`."

Choosing `/mnt/session/outputs/` as the destination has a practical benefit: files written there become available through the Files API, scoped to that session, so you can download the edited config afterward.